Adspirer Retail Ads is a Claude plugin for Amazon Ads and Walmart Connect retail media, and its marketplace listing on claude.com names two investigative tasks among its abilities. The first is finding products and search terms that are wasting ad spend. The second is researching shopper keywords. Both are done from Claude through the Retail Ads MCP server that Adspirer hosts.